A business outside the US should not be offered tax preparation at Step 9 of its month-end close, because that offer is US only. For a Xero ledger, the decision draws on the organisation's details: base currency and country from `get_organisation_info`, and financial year end from `get_organisation_financial_year`. The offer in question is `/tax-prep`, and the skill that makes or withholds it is month-end-prep, part of Anthropic's Small Business plugin.